Mei manages a marketing team and would like the records of her team's automated Claude jobs kept for a different length of time. She does not know where that is changed or whom to ask.

On Claude Enterprise plans, the people who can make the change are Owners and Primary Owners. They set the chat retention period, or the retention period for all data, in Organization settings > Data and Privacy. These two settings matter to Mei because, as Anthropic announced on December 8, 2026, most Claude Cowork scheduled task runs follow the chat retention period, or the period for all data if that one is shorter. Her next step is to ask an Owner or Primary Owner in her organization to open Data and Privacy and adjust the relevant period.